`DefaultAioHttpClient` is imported from `anthropic` and handed to `AsyncAnthropic` as `http_client`. Doing so makes the Anthropic Python SDK's async client use `aiohttp` as its HTTP backend in place of the default, `httpx2`, for better concurrency. Install it with `pip install "anthropic[aiohttp]"`.

```python
import asyncio
from anthropic import AsyncAnthropic, DefaultAioHttpClient


async def main() -> None:
    async with AsyncAnthropic(http_client=DefaultAioHttpClient()) as client:
        message = await client.messages.create(
            max_tokens=1024,
            messages=[{"role": "user", "content": "Hello, Claude"}],
            model="claude-opus-5-6",
        )
        print(message.content)


asyncio.run(main())
```